The accessibility-review skill, part of the Design plugin in Anthropic's knowledge-work-plugins repository, contains a WCAG 2.1 AA quick reference: a short list of numbered accessibility criteria used when auditing a design or page. The list is organized under four headings, which appear in this order: Perceivable, Operable, Understandable and Robust.